**Q: In the regulatory-legal `policy-diff` skill, a "Full" gap only means our policy is silent on the requirement, correct?**

A: That is only half of it. The `policy-diff` skill in Anthropic's claude-for-legal repository compares a regulation with a company policy and grades each gap on three levels. Full covers two situations: the policy doesn't address the requirement, or the policy contradicts it. A policy that says the opposite of what the new rule demands is therefore a Full gap too. Partial applies when the policy addresses one part of the requirement but not another, which the skill phrases as "policy addresses X but not Y". None applies when the policy already covers what the rule requires.